The portal setup for an internal organization's Enterprise Frontier Safeguards (EFS, in beta) begins from the organization that carries customers' traffic: select it, then follow the steps on the **Enterprise Frontier Safeguards** card under **Programs**. The internal organization, used by staff for Claude, stays out of it until linked. Using it to open the Verification Portal (https://portal.anthropic.com), using it to accept terms, or requesting zero data retention (ZDR) for it can each block the link.